A director is running several sales at once. On one of them, bidders need written instructions for submitting offers. Across all of them, he keeps losing sight of which milestone comes next and what remains to be done.

The Investment Banking Plugin in Anthropic's `anthropics/financial-services` repository offers a command for each problem:

```
/process-letter [deal]
/deal-tracker
```

`/process-letter [deal]` drafts bid instructions and process correspondence. He names the deal in place of `[deal]`, so the command knows which transaction the letter concerns. `/deal-tracker` is typed alone, with no argument, and it tracks live deals, milestones and action items. The plugin files process letters under its Deal Materials features and deal tracking under Transaction Support. He reads the letter closely before sending it, because the repository says that drafted work product is for review by a qualified professional.